Finding out what an nCino release contains, checking package dependencies, looking up a known issue or a help article, and confirming which sandbox orgs are available to a given administrator are all questions that can be put to Claude directly. The connector that makes this possible is the nCino MCP, offered in the Claude marketplace for nCino administrators.